**Logins and federation profiles: workspace rules and the `org:admin` exception**

A login used by the Anthropic Terraform provider acts in the workspace picked during sign-in, falling back to the organization's default workspace. A federation profile acts in the workspace of its federation rule. If the rule covers all workspaces or more than one, the profile file's own `workspace_id` setting decides, not the provider block's. Neither rule holds when `org:admin` is the token's only OAuth scope. Such a token is organization-level, as an Admin API key is, and its provider block can't set `workspace_id`.